# Worked example: pointing Claude at one button

A developer is building an iPhone app in Claude Code Desktop on macOS, with the iOS Simulator pane (public beta) showing the app next to the conversation. A button three screens deep has the wrong label, and several similar buttons sit near it. She runs Claude Desktop v18.58791.0 or later, which the **Select element** feature requires.

**Waiting for the device.** A **Claude is using this device** badge sits above the screen, meaning that Claude is driving the simulator. She keeps her hands off until the badge clears, so that the result of Claude's check reflects the app and not her input.

**Reaching the screen.** The pane is interactive, so she clicks and drags on the device screen to tap and swipe to the page with the button. She and Claude drive the same device, and her taps change the app state that Claude sees. Tapping through first and asking afterward is how to get a specific screen checked.

**Marking the element.** In the controls under the device she looks for the **Select element** button. Her pane is too narrow to show it, so she opens the **More actions** menu under the device and clicks the **Select element** option there. She clicks the button on the device screen, a card opens, and she clicks **Add to chat**.

**Returning to normal input.** To tap and swipe in the app again, she clicks **Select element** a second time.

**Sending.** Her message asks Claude to fix the label. With it, Claude receives details of each element she added, such as a picture of the button and its accessibility label and value.